**Logging which custom tool an agent called, and with what arguments**

To record custom tool activity from a Claude Managed Agents session, a Python client needs the tool's name and a serialized form of its arguments. Both come from one stream event. The name is in its `name` attribute, the arguments are in `input`, and `json.dumps(event.input)` produces JSON text for a log line. That event's type is `agent.custom_tool_use`.

```python
import json

def describe(event) -> str:  # for agent.custom_tool_use events
    return f"{event.name} {json.dumps(event.input)}"
```